Chase Adams, Rocket Money's VP of AI Engineering, reported on hallucinations, meaning cases of a model making something up, in Rowan, the company's Claude-based financial agent. Anthropic's Rocket Money case study quotes him: "We haven't had any meaningful hallucination patterns, and when someone thinks they've found one, it usually turns out to be a data problem, not the model making something up." The assessment is Adams's account of his team's experience with Rowan.